**Q: We run some of our Claude Managed Agents environments in the cloud and some self-hosted. Do I need two different Terraform data sources to look them up?**

No, one data source handles both. The Anthropic Terraform provider, installed with `source = "anthropics/anthropic"`, includes the `anthropic_beta_environment` data source. It reads a unified Environment resource that covers cloud environments and self-hosted environments alike, so the same kind of block works for either:

```hcl
data "anthropic_beta_environment" "example" {
  environment_id = var.environment_id
}
```

The provider is in public beta. Anthropic describes it as beta pre-release software and warns that there may be breaking changes that require updates to your configuration as development continues.